# `_state.json` and `state.json` are different files

One leading underscore separates an input from an output in hillclimb eval reporting, the tooling in the Claude API skill that turns eval runs into `report.html`.

`state.json` is the output of an adapter. It follows state schema v2 and is the one file that the adapter and the renderer have in common. The adapter copes with whatever the run directory looks like, and the renderer turns the state into the report.

`_state.json`, at `.claude/hillclimb/<flow>/_state.json`, is an input to the built-in adapter. When it declares `metrics` or `perf_fields`, the adapter passes them through to the state.

The two files are held to different standards:

- **`metrics`.** The output state must contain this array. The input file may skip it, in which case `adapter.load()` infers the metrics from the union of `grade` keys.
- **`perf_fields`.** This `PerfField[]` array, which selects the runtime fields shown in the report, is optional in the state. Without it, the renderer falls back to its default set.
- **Naming.** The schema defines what `adapter.load()` produces, not what it demands on disk. Another input, `results.jsonl`, shows the same leniency: `id`, `prompt_id` and `case_id` all work as the name of the case id.

Here is a `_state.json` that trims the runtime columns and leaves the metrics to inference:

```json
{ "perf_fields": [{ "id": "cost_usd" }, { "id": "tool_calls" }] }
```

The renderer is relaxed in its own way. Given a state with nothing but `metrics`, `variants` and `examples`, it produces a working report and hides the parts it has no data for. Reps, splits, judge explanations, attachments and CIs are displayed once the state includes them.